When a Claude Enterprise organization's AI security server denies a file or request through Inference hooks, the error can tell the user whom to contact or where to request an exception. That guidance comes last, after the `deny_reason` returned for that request (when present) and a blank line. Three choices exist: keep the built-in default that directs users to contact their administrators, write your own text within 500 characters, or switch the addition off so the `deny_reason` stands alone. The setting is named **Custom blocked prompt message**.